The Platform Zero Data Retention terms are accepted by an admin in the Verification Portal when a Claude Platform vendor's customers ("end customers") apply to Anthropic for zero data retention (ZDR) on Covered Models. The Enterprise Frontier Safeguards terms don't replace them. If the terms don't show, the vendor asks its account team. After acceptance, the vendor checks that access is on and moves no end customer's traffic until Anthropic has approved that customer.